**Files can still expire after Anthropic loses access**

Transcripts and Safety Cases in your Amazon S3 bucket continue to expire after Anthropic's access ends, because the bucket's lifecycle rules stay in force until you edit them. Sealed Safety Data behaves differently and sits in the bucket until you delete it yourself. Both hold for customer-owned storage under Enterprise Frontier Safeguards (EFS, in beta). The action that ends access is removing the bucket's IAM roles, done in CloudFormation, Terraform or your own tooling, whichever one made them.